A board-game publisher's internal tool researches historical settings, and its settings menu lists Claude models newest first, labeled best to worst. Anthropic's November 3, 2026 results on DeepResearch Bench II, a benchmark for research agents, give a different order on the 44 fully graded tasks. Effort is the per-request level that trades cost for intelligence.

| Model | Effort | Score |
| --- | --- | --- |
| Claude Fable 5.1 | `high` | 62.5% |
| Claude Fable 5.1 | `medium` | 62.1% |
| Claude Fable 5.1 | `low` | 60.2% |
| Claude Opus 5.5 | `medium` | 59.6% |
| Claude Fable 5.2 | `high` | 57.7% |
| Claude Sonnet 5.5 | `high` | 57.2% |
| Claude Fable 5.2 | `medium` | 55.0% |
| Claude Fable 5.2 | `low` | 54.5% |

Claude Fable 5.2 ran before its release, and six tasks, including four on biology, are excluded. The developer can shortlist from this table and order the menu after testing the publisher's own topics.